**I fixed the stale web setting on my session's tools after the error, and nothing is happening. What did I miss?**

Probably the last step. When a Claude Managed Agents session (beta, header `managed-agents-2026-04-01`) finds that a previously accepted `web_search` or `web_fetch` setting is no longer valid, it emits `session.error` and goes back to `idle` without retrying. Recovery has three steps:

1. Update the session's tools to correct the setting, which you have done.
2. Update the agent as well, so that new sessions start with the corrected configuration.
3. Send a new `user.message` to continue the session.

The message is what gets this session moving again. The agent update matters for later sessions, which otherwise start from the uncorrected definition.